**Q: Claude Team got the merged Cowork-and-chat app before Enterprise did, right?**

The order was the reverse. Anthropic announced on September 16, 2026 that Claude Cowork, its separate place for bigger work, was merging with chat into one Claude, starting with Pro, Max, and Ultra plans. It later added two updates to that announcement. The first, dated October 23, said the unified experience was generally available for Claude Enterprise. The second, dated November 12, said it was generally available for Claude Team. By Anthropic's own updates, then, Enterprise reached general availability on October 23 and Team followed on November 12.